Priya leads a four-person engineering team at a logistics startup. Her colleagues draft instructions for Claude in one tool, test them in another, and discuss changes somewhere else. She asks whether there is a single home for all of that work.

Anthropic announced a redesigned Anthropic Console for this purpose. In its words, the redesign was meant "to serve as one place to build, test, and iterate on your AI deployment with Claude and your teammates." The Console already held tools for writing, evaluating and optimizing prompts, and the redesign added ways to work on them together.

At the announcement, Anthropic said the upgraded Anthropic Console was available to all users. Priya's team could log in to get started, or read Anthropic's documentation to learn more.